Rust and PHP developers starting with Claude Managed Agents (beta) each install a companion package next to the Anthropic SDK. In Rust the companion is `tokio`, added with two features enabled. In PHP it is Guzzle at version constraint `^7`, requested in the same Composer command as the SDK.

```bash
# Rust
cargo add anthropic
cargo add tokio --features macros,rt-multi-thread

# PHP
composer require "anthropic-ai/sdk" "guzzlehttp/guzzle:^7"
```

The SDK package is called `anthropic` for Cargo and `anthropic-ai/sdk` for Composer.